A usage spike check for Claude Enterprise members compares two weeks of daily cost from the Usage and Cost Analytics API. The Python SDK request covers the trailing 2 weeks:

```python
cost_rows = client.beta.organization.analytics.cost.list(
    starting_at="2026-06-09T00:00:00Z",
    ending_at="2026-06-23T00:00:00Z",
    time_bucket_width="1d",
    actor_types=["user_actor"],
    group_by=["actor"],
    limit=1000,
)
```

Group the rows by `group.actor.user_id`, total the latest 7 days and the 7 before them, and flag members whose recent total exceeds the earlier one by your chosen multiple, such as three. Recent cost can still change and the last day might be partial. Shifting both dates 1 day earlier drops that day.